**Q: A colleague mentioned an Anthropic report that scores how well people use AI. What is it actually measuring?**

Your colleague likely means the AI Fluency Index, an Anthropic Education Report originally published on February 23, 2026. It measured 11 observable behaviors across thousands of Claude.ai conversations to understand how people develop the skills to collaborate with AI. Examples of those behaviors include refining a first response, clarifying a goal and checking facts.

The report recorded whether each behavior was present or absent in anonymized conversations. Anthropic described the result as a baseline measurement of how people collaborated with AI at that time, and as a foundation for tracking how those behaviors evolve over time as models change.